# How to Add Trusted Infrastructure to Claude Code Auto Mode

In auto mode, a classifier reviews Claude Code's tool calls in place of routine permission prompts. It treats any destination missing from `autoMode.environment` as external and a possible exfiltration target. For most organizations, filling in this one field is the whole configuration job.

1. **Open the right file.** Use `~/.claude/settings.json` for one developer or managed settings for a whole organization. The classifier ignores `autoMode` in a project's `.claude/settings.json` and `.claude/settings.local.json`.

2. **Keep the built-in entries.** Put the literal string `"$defaults"` in the array, in any position, so that your entries are added alongside the defaults.

3. **Add entries in the recommended order.** Begin with your source control org and key internal services. Trusted domains and cloud buckets come next. Leave the remaining entries until a block shows that you need them.

4. **Write in plain language.** The classifier interprets each string as a natural-language rule, not as a regex or tool pattern. Describe the infrastructure as you would to an engineer who has just joined.

After the first two rounds, the file might look like this:

```json
{
  "autoMode": {
    "environment": [
      "$defaults",
      "Source control: github.example.com/acme-corp and all repos under it",
      "Trusted cloud buckets: s3://acme-build-artifacts, gs://acme-ml-datasets",
      "Trusted internal domains: *.corp.example.com, api.internal.example.com",
      "Key internal services: Jenkins at ci.example.com, Artifactory at artifacts.example.com"
    ]
  }
}
```

5. **Check the result.** Save the file, then run the command below and confirm that your entries appear among the rules:

```bash
claude auto-mode config
```